A program officer at a workforce foundation is reading about a hiring-technology company and wants to know whether its mission shaped which AI supplier it chose, or whether the decision was purely technical.

For Skillfully, mission was one of two stated reasons. Beyond Claude's performance, Skillfully selected Claude because both it and Anthropic are public benefit corporations. Skillfully's own purpose is creating a more meritocratic job market, and CEO Brett Waikart said inclusivity and accessibility of opportunity are "in our DNA." He drew the parallel this way: "It's not a small thing that Anthropic is also a public benefit corporation. We focus on human-centric hiring, they focus on human-centric AI." Anthropic's case study describes this shared commitment to responsible innovation as making Claude the clear choice for the platform.